**MYOB's three hard limits**

MYOB has three hard limits that the report-builder skill in Anthropic's Small Business plugin says are worth stating in the report. First, it has no bank or cash balances, so Claude says a cash position is unavailable rather than substituting accounts receivable. Second, it has no customer contact detail, only names and balances. Third, reporting covers the current financial year and the two before it, so a four-year comparison is declared unavailable instead of being returned as a short series that looks complete.